Mei operates a Claude apps gateway with two upstreams, one with `provider: anthropic` and one on Amazon Bedrock. She notices that a stalled request to the first gives up after about two minutes, while a stalled request to the second hangs far longer. She also fears that a timeout might cut off long answers midway.

The setting involved is `timeouts.upstream_ttfb_ms` in `gateway.yaml`, the maximum wait for the upstream's response headers, known as time to first byte. Its default is 120000. Mei left the key unset, and in that case the default applies to `provider: anthropic` upstreams, while on every other provider the gateway waits up to one hour for the response to start.

Long answers are safe from this timeout. It covers only the wait for headers, and after they arrive the response body streams with no wall-clock cap.